**Worked example: a plant manager reaches Step 10 of Claude for Manufacturing onboarding**

Suppose a plant manager is partway through the `onboarding` skill of the Claude for Manufacturing plugin, and none of the plant's commercial rates is set in an `MFG_*` environment variable. This is how the skill directs Claude through the step.

1. **The name.** The manager has not said who they are, so Claude asks who is giving the rates. Every confirmed rate carries that name and the date, and the skill forbids inferring a name.

2. **Margin.** Claude uses the plain question, "What margin do you usually quote at, and is there any customer or kind of job where it's different?" The manager gives a usual figure and mentions one customer that differs. Claude records a default plus `by_customer` and `by_job_type` overrides in the `MFG_MARGIN_RULES` JSON shape. The manager is never asked to write JSON.

3. **Downtime cost per hour.** Claude asks for it explicitly. The manager does not know it, and the skill does not allow Claude to compute it here. The question matters because, lacking this figure, the morning report prices scrap only, "permanently, and quietly."

4. **The unknown.** Since nobody has the value, it is treated as a marked placeholder with its assumption stated. It goes into the rates file beside the confirmed rates, labelled, and onto the gaps list, the report of what setup still lacks. Once the real number arrives, it becomes confirmed and leaves that list.

5. **The check.** The values appear one time, in the approval draft under the heading "Commercial rates — internal, check these before you say yes," so the manager can catch a typo. Nothing is written before the yes. Afterwards Claude confirms the rates by name and does not state their values.